"Coming Up:" is the label that closes Recent News & Developments in the Sales/BD template of the S&P Global plugin's tear-sheet skill. It introduces upcoming catalysts, meaning events ahead for the prospect such as earnings dates, pending divestitures, product launches, investor days and regulatory milestones. Claude is told to pull them from earnings call commentary and from M&A data on pending transactions. According to the template, these events create natural engagement windows for sales outreach and are often the best reason to reach out.